**Before altering a turn in progress or setting tool choice**

Two design decisions in a Claude API agent call for extra care. The first is how tool choice is handled. The second is whether the application changes anything partway through a turn. In an agent where Claude both thinks and calls tools, neither decision is free of constraints, because Claude Platform has rules for each. They are part of thinking with tool use, the name for the rules that apply when the two features operate together.